**Q: Our network does TLS inspection. Will the fingerprint Claude Code shows for the Claude for Government gateway still be the one Anthropic gave us?**

Not for users behind the inspection, if it covers connections to the gateway. Claude Code shows those users the fingerprint of the certificate that the inspection presents for the gateway's host. Ask the team that runs the inspection for that fingerprint and publish it in addition to the one from your Anthropic representative.

Trust is tied to the certificate the device sees. Each time that certificate changes, the device's user confirms the new fingerprint and signs in again. The value on screen is the first 16 characters of the SHA-256 fingerprint, compared ignoring colons and letter case. Claude Code is in early access in Claude for Government.